Claude Enterprise organization roles include primary owner, organization owner, and user, and each member of a Claude Enterprise organization has one such role. Groups are a separate mechanism that connects members to custom roles. They belong to the parent organization, the holder of linked organizations that a company with Claude Enterprise normally has.